How much a chart's labels take for granted is something a user can influence when Claude charts an uploaded CSV in conversation at claude.ai, on web or desktop. A person preparing a correlation matrix of study habits and GPA for a committee meeting can say so in the prompt, with a phrase such as "for a committee." The part of the prompt that shapes the labels in this way is the named audience.